# Monitoring spec: dashboards and alerts for Plugins API traffic

This spec covers the jobs that call the Plugins API for a Claude Enterprise organization.

**Panel 1: request rate.** Plot reads against a line at 300 requests per minute and writes against a line at 60. Sum over every key, because the limits apply per organization across all of its keys. Leave other Admin API calls off this panel, since their limits are separate.

**Attribution rule.** Group a read that passes `organization_id` under the organization where its key was created. If the key has no organization of its own, group it under the parent organization, whose limit it consumes.

**Panel 2: marketplace validation.** The two validation endpoints share a further limit of 10 requests per minute, and they also count toward the 300 reads. Both limits are checked before the request body is read. Keep `anthropic-ratelimit-requests-*` header values from validation in their own series, because there they describe the 10-per-minute limit. On a `429` they describe whichever limit refused the request.

**Alert A: `429` volume.** Do not label every `429` as a rate-limit breach. An upload, a served-version change or a validation can get one when the service briefly lacks capacity, and an upload gets one when the organization is over its content-scan rate. The jobs respond identically in all cases, sleeping for the seconds in `retry-after` before retrying.

**Alert B: server failures.** Track `500` (internal error) and `503` (usually temporary) separately. Jobs retry a `503` with backoff only when the request is safe to repeat, and they stop at a retry cap that our team chooses. Page the on-call engineer when that cap is reached.